# Pre-release checklist for a Claude API tool loop that sends reminders

This checklist is for agents running on a model with preserved thinking (Claude Fable 5.2, Claude Mythos 5.2, Claude Fable 5.1, Claude Mythos 5.1, Opus 5.5+, Sonnet 5.5+ or Claude Haiku 5.5). On these models, a change to content already sent invalidates the `thinking` blocks that come after it.

1. **The reminder uses the turn-scoped form.** A one-turn instruction is appended after the `tool_result` message it concerns, and the request carries the beta `mid-conversation-system-clear-at-2026-08-21`:

   ```json
   {"role": "system", "clear_at": "next_user_message", "content": "Summarize this result in one paragraph."}
   ```

2. **A fallback exists where the beta is not in use.** The reminder then becomes a `text` block placed after the `tool_result` blocks in that same user message. Earlier copies are not removed, and these models act on the most recent one.

3. **Sonnet 5.5 is handled separately.** For that model, the loop does not attach a reminder of either kind after every tool result.

4. **Every system message has a legal predecessor.** The message before a mid-conversation `role: "system"` entry is a user message, or an assistant message whose last part is a server-tool result. A 400 from any other position is a placement problem and says nothing about whether thinking stayed valid.

5. **No cache marker sits on the reminder.** A turn-scoped message is text only and takes no `cache_control`. The breakpoint belongs on the preceding user turn.

6. **The store echoes wire bytes.** `messages` is saved exactly as sent and assistant content exactly as received. Text blocks keep their whitespace, and `tool_use.input` goes back as the API produced it. Code that needs cleaned-up arguments to run the tool works on a separate normalized copy.